# Lookalike terms in plugin scanning and availability

Several signals in the Plugins API for Claude Enterprise sound similar and mean different things. This page separates them in pairs.

## `scan_pending` and `scan_failed`

Both are `error_code` values about the content scan of a plugin version. `scan_pending` comes with status 409 and is temporary: the version's `content_scan` reads `processing`, and the request can be retried once the scan finishes. `scan_failed` comes with status 400 and means that the scan blocks the version, so it cannot be served. Choosing another version is one way forward.

## `scan_pending` and `registration_pending`

The shared word hides different subjects. `registration_pending` is a 503, and it describes an upload whose files were stored while the plugin's skills could not yet be made available to members. `scan_pending` describes a scan that has not finished.

## A completed scan and a favourable scan

On the Compliance API Activity Feed, `claude_plugin_security_scan_completed` is emitted whenever a scan ends with `status: completed`, whatever its `assessment`. The event name alone therefore does not show the verdict. A scan that ends `errored` produces no event at all, so a job that waits only for this event never hears about that outcome.

## `plugin_version` and a version ID

The scan event contains a value called `plugin_version`. It is not a version ID, and no field of a Plugins API plugin version corresponds to it. Do not place it in the `{version}` position of `GET /v1/organizations/plugins/{plugin_id}/versions/{version}`, and do not try to match it against a version's fields.